The Claude Messages API is stateless: a request does not automatically include what was said in earlier requests. To hold a multi-turn conversation, the caller sends the full history, both the user turns and the assistant turns, in the `messages` array each time. The exception is a conversation that uses a message thread, where the rule about resending everything does not apply.